The tax-season-organizer skill in Anthropic's Small Business plugin includes a safe harbor note in the summary of its quarterly estimate example. The note says that, to avoid an underpayment penalty, total 2025 payments should be at least 100% of 2024 tax, or 110% if 2024 AGI (adjusted gross income) was above USD 150,000. The example does not supply the 2024 figure itself and tells the user to ask their accountant for it.